The scheduled task form can produce a Claude Code cloud scheduled task. Examples of what leads to one are adding a repository, adding a GitHub event trigger, and adding an API trigger; these are illustrations rather than a complete list. The choice affects Claude Enterprise organizations that use the Compliance API, because its remote session list, which covers sessions running in the cloud, does not return most runs of such a task. A run belonging to a project in the new projects experience is the exception and can appear.